Couples fill in a free-text wish box on a wedding florist's PHP site, and the florist wants each entry turned into a short bouquet proposal. The developer's setup notes list a single package to install, which is one short.

The Anthropic PHP SDK is published on Packagist as `anthropic-ai/sdk`, and it is installed together with Guzzle 7:

```bash
composer require "anthropic-ai/sdk" "guzzlehttp/guzzle:^7"
```

The script loads Composer's autoloader first, then imports `Anthropic\Client` and `Anthropic\Messages\Model`. The `create` call takes named arguments: `model`, `maxTokens` (camel case in PHP) and `messages`. The constant `Model::CLAUDE_OPUS_5_6` selects Claude Opus 5.6, and the reply is in `$message->content`.

```php
<?php

require 'vendor/autoload.php';

use Anthropic\Client;
use Anthropic\Messages\Model;

$client = new Client();
$message = $client->messages->create(
    model: Model::CLAUDE_OPUS_5_6,
    maxTokens: 1024,
    messages: [['role' => 'user', 'content' => 'Propose a bouquet: rustic, autumn colors.']],
);
print_r($message->content);
```